# Admin API support in the Anthropic PHP SDK, August to September 2026

The Anthropic PHP SDK's support for organization administration grew over several releases. Version 0.45.0, released on 2026-08-31, added support for organization compliance settings in the Admin API. The same release changed beta webhooks: it introduced `parse_unverified`, and `unwrap` began verifying webhook signatures.

Rate limits changed in two steps. On 2026-09-18, version 0.50.0 added `group`, which carries a `display_name`, and deprecated the older `group_type`. Ten days later, version 0.52.0 (2026-09-28) added `include_inherited` and `source` to workspace rate limits. Code written against 0.50.0 or later should read `group` rather than `group_type`.

The largest addition came with version 0.53.0 on 2026-09-30, which marked the Organization API endpoints as generally available (GA). It also brought these areas into the Admin API:

- Claude Enterprise analytics
- spend limits
- groups and roles for role-based access control (RBAC)
- per-user usage and cost reports, as part of analytics
- Plugins and Plugin Marketplaces

Version 0.53.0 also made it possible to remove a plugin's org-wide installation setting.

Spend limits were split across two releases with the same date. They entered the Admin API in 0.53.0, but the endpoint that lists them was added in version 0.54.0, also dated 2026-09-30. A PHP tool that enumerates spend limits therefore needs 0.54.0 or later, while one that only pulls per-user cost reports can run on 0.53.0.